**Q: My agent's conversation history has grown very long. Can the Claude API summarize it, and what do I do with the summary afterward?**

Use the beta API's `compaction` parameter. Setting it on `POST /v1/messages` turns the call into a compaction request. The conversation in `messages` is summarized, and the response holds only the resulting `compaction` block, with a `stop_reason` of `"compaction"`.

On later requests, send that block first in `messages`, in place of the messages that it summarizes, and put newer turns after it.

One restriction applies: `compaction` cannot be combined with `context_management`, the parameter that controls how Claude manages context across multiple requests. A request can use one or the other.